**A weekly summary that nobody has to start**

For a summary that an agent should produce every week, application code does not need to create each session and kick it off. Claude Managed Agents can create the session on its own at each firing of a schedule, so the per-session kickoff step drops out of the design. The feature that does this is a deployment. Create one by calling `deployments.create()` and supplying both `schedule` and `initial_events`.